**Transformations skill (Cloudinary plugin for Claude)**

The transformations skill is one of the skills included in the Cloudinary plugin for Claude. It works on Cloudinary delivery URLs, and it does two things with them: it builds them and it validates them. Its input is natural language, so a user describes the wanted transformation in plain words. One example request from the plugin's listing is "Generate a transformation URL that crops to 400x300 with face detection and auto quality".